**Q: I'm new to teaching history and keep seeing "C3 inquiry arc" in Anthropic's lesson planning skill. What are its parts?**

The social studies reference of `k12-lesson-plan-creation`, a skill in Anthropic's k12-teacher-skills repository, lays out the C3 Framework inquiry arc in four parts. The first is developing compelling and supporting questions, which sparks curiosity and drives a unit. The second is applying disciplinary concepts and tools from civics, economics, geography and history. Third comes evaluating sources and using evidence, which the reference ties to disciplinary literacy and critical thinking. The last is communicating conclusions and taking informed action, the civic application. Social studies and history lessons built with the skill are meant to follow this arc.